# Choosing a `suggest_patches` Value in the Claude Security GitHub Action

The `suggest_patches` input of Anthropic's Claude Security GitHub Action controls suggested fixes. It defaults to `true`; the values `later` and `false` change how a run behaves.

| Value | Effect |
| --- | --- |
| `true` | The default |
| `later` | Suggested fixes are left to a second job |
| `false` | Suggested fixes are left out |

**With `later`,** the second job receives the first job's `report` output through its own `report` input, then drafts and posts only the fixes. Where a finding needs a new fix, an artifact carries the report across. It is retained for one day, and anyone with read access to the repository can download it.

The two-job arrangement affects the `skipped` output. Every run given the input `report` sets `skipped` to `true`, as does any run that passes without a verdict. The action's third output, `receipt`, serves the step `Receipt`.

**With `false`,** the setting is one of the listed remedies for a job that times out:

```yaml
with:
  suggest_patches: false
```

The other remedies are to raise `scan_agents`, to lower `scan_effort` or `change_scan_effort`, or to raise `timeout-minutes`, whose maximum is 360. On Amazon Bedrock, a longer timeout also requires raising `role-duration-seconds` and the role's maximum session duration.